**Loading summary sections into separate database columns**

*I want parties, rent and responsibilities stored in their own fields. How do I split up a legal summary from Claude Opus 5.6 without brittle string hunting?*

Ask in the prompt for each section inside its own XML tags, such as `<parties involved>` and `</parties involved>`. With the sections tagged, you can parse each one out in a post-processing step. In Python, where `summary` is the text Claude returned:

```python
import re

match = re.search(r"<parties involved>(.*?)</parties involved>", summary, re.DOTALL)
parties = match.group(1).strip() if match else None
```

Anthropic's legal summarization guide takes this tagging approach for sublease agreements. The result is a set of structured summaries that all follow the same pattern, and you can adapt the sections to your use case, for instance one tag per column.